**How the end-to-end judge grades answers**

The judge in the end-to-end evaluation of the Claude Cookbook guide "Retrieval augmented generation" (July 2, 2024) grades on substance rather than wording. In the recorded run, Claude 3.5 Sonnet marked a Generated Answer correct when it captured the key points of the reference Correct Answer with no critical omissions and no contradictions. Different phrasing did not count against an answer, and neither did extra detail, as long as that detail did not contradict the reference.